Anyone who wants to try Anthropic's single-agent-loop-kit needs a multi-agent system to run it on, and the repository supplies one. The practice system is a small, runnable support desk for Tamberwick Home, a fictional company whose details are all invented. Its subagents were built so that each has a known right answer when audited. In the GitHub repository, this Tamberwick Home support desk lives under `examples/support-desk`.